Cutting token cost and response time on Claude Opus 5 is mainly a job for the `low` and `medium` effort levels, which can be used freely as long as evals confirm quality. Demanding agentic and coding tasks point to `xhigh`, and `max` is for tasks worth unconstrained token spending. The default of the five levels, `high`, is the recommended baseline. Values inherited from a previous model should give way to a new effort sweep, meaning a test of the levels against your own evals.